**Sizing a job for Claude's sandbox**

One CPU, 5 GiB of RAM and 5 GiB of workspace storage are the resources available when Claude runs code in Anthropic's sandbox through the Claude API. A script written there runs on Python 3.11, on a Linux-based system with the x86_64 architecture, also called AMD64. A developer asking Claude to analyze a large dataset can compare the job's memory and disk needs with those figures. They describe the secure container used by the code execution tool.